**Removing the race by letting one thread own the lists**

If only one thread ever touches the result lists, nothing can race on them. A Python scraper achieves this by creating local `results` and `failed_urls` lists in `scrape_urls()`, handing each URL to a `ThreadPoolExecutor`, and having the main thread loop over `as_completed(futures)` and append each `future.result()`:

```python
futures = [executor.submit(self.fetch_url, url) for url in urls]
for future in as_completed(futures):
    result = future.result()
```

Once every thread has finished, `self.results` and `self.failed_urls` are set a single time. Claude Sonnet 4.6 (`claude-sonnet-4-6`) names this Option 3, its recommended fix, in the May 22, 2025 Claude Cookbook memory tool tutorial.